**Decision guide: which activity type answers an access question on Claude Platform**

The Claude Compliance API's feed, `GET /v1/compliance/activities`, separates apps, consents, service accounts and organizations. Pick the `activity_types[]` values that match the question.

**Did an OAuth app itself change?** Use `platform_oauth_app_created`, `platform_oauth_app_updated` and `platform_oauth_app_revoked`.

**Can the app still authenticate with a given client secret?** Compare `platform_oauth_app_client_secret_created`, after which the secret works for authentication, with `platform_oauth_app_client_secret_revoked`, after which it does not.

**Did one of our members let an app in?** That consent is an OAuth connection. `platform_oauth_connection_granted` records a member approving the app's request to connect. `platform_oauth_connection_revoked` records the end of the consent, after which the app cannot get new tokens through the connection. The absence of a revocation does not prove that a connection is still active. When the app revokes it, or the organization that registered the app does, the event is recorded only in that registering organization, and possibly not at all.

**Was a service account set up, edited or retired?** Use `platform_service_account_created`, `platform_service_account_updated` and `platform_service_account_archived`.

**Which workspaces did a service account join or leave?** Use `platform_service_account_workspace_member_added` and `platform_service_account_workspace_member_removed`. A change of its role within a workspace is `platform_service_account_workspace_member_updated`.

**Where did a new Claude Console organization come from?** Use `platform_organization_created`, which is logged when an owner of the organization creates a Claude Console organization under the same parent organization.